A shopping comparison assistant needs to list the links it found beneath the search that produced them. So far the developer has paired searches and links by arrival order and pulled addresses out of the answer's prose.

The Claude Messages API provides both the pairing and the links as structured fields when a web search response is streamed. The `web_search_tool_result` block, which holds the results, has a `tool_use_id` equal to the `id` of the preceding `server_tool_use` block, which is the search call. For example, both can show `srvtoolu_014hJH82Qum7Td6UV8gDXThB`.

The result block's `content` is an array of items of type `web_search_result`. Each has four fields besides its type: `title`, `url`, `encrypted_content` and `page_age`. The assistant can store each search by `id`, look it up by `tool_use_id`, and render `title` and `url` as links. Because `page_age` can be `null`, code that displays it must handle a missing value.